Priyanka, a platform engineer, is writing a Terraform module that summarizes where each of her team's agents may get the links it fetches. She wants to know whether she needs one piece of logic for links found by custom tools and another for links found by Anthropic's web tools.

One piece of logic covers both. The Anthropic Terraform provider (`anthropics/anthropic`, in public beta) has an `anthropic_beta_agent` data source that reads a Claude Managed Agents agent. It exposes two read-only blocks:

```
tools.agent_toolset_20260401.configs.web_fetch.url_sources.client_tool_results
tools.agent_toolset_20260401.configs.web_fetch.url_sources.server_tool_results
```

The first concerns custom tools' results, and the second concerns results of the web_search and web_fetch tools. Both blocks have the same four nested attributes: `all`, `except`, `none` and `only`. Priyanka can handle those four names once and apply the handling to each block. Since the provider is in beta, breaking changes may require updates to her configuration later.